Sixty-four subagents can run at the same time in one session by default as of Claude Code 2.1.349, up from the earlier limit of 20. Memory affects the number: with 4 GB or less, the default is 32 rather than 64. A user who wants some other ceiling on concurrent subagents chooses it by setting `CLAUDE_CODE_MAX_CONCURRENT_SUBAGENTS`.